Scientific use cases are "some of the hardest reasoning problems out there," according to Ashu Singhal, who said that solving them will define the next generation of AI. The ambition of Singhal's company reaches past routine automation toward AI that designs experiments, guides the collection of data and optimizes protocols in real time, amplifying scientists instead of replacing them. The company is Benchling, which Singhal co-founded and which is pursuing this vision with Anthropic and AWS.